**Four commands, four kinds of addressing**

Claude edits files through the Claude API's text editor tool by naming a command and a target, and the application carries out the change. The tool is declared as `{"type": "text_editor_20250728", "name": "str_replace_based_edit_tool"}`; Java developers can use the typed `ToolTextEditor20250728` builder from `com.anthropic.models.messages`, whose naming pattern the other statically typed SDKs share. In each `tool_use` block, `input.command` is `view`, `create`, `str_replace` or `insert`. All four take a `path`, which comes from the model and must be checked against the project root before anything executes. What separates them is how they point at content.

`view` addresses a file or a directory. It returns file contents or a directory listing, and an optional `view_range` input may accompany it. The declaration's optional `max_characters` field caps the size of this output.

`create` addresses a whole file. It writes `file_text` to `path`, whether or not something is there already, so the handler should make a backup when the file exists.

`str_replace` addresses by text. The handler looks for `old_str` and substitutes `new_str`, and the match must be unique: zero matches is an error, and so is more than one. In a file where `retries = 3` appears twice, that string cannot serve as `old_str`.

`insert` addresses by position. It places `insert_text` after line `insert_line`, and `0` stands for the beginning of the file. This input adds a heading above the current first line:

```json
{"command": "insert", "path": "CHANGELOG.md", "insert_line": 0, "insert_text": "# Changelog\n"}
```